A leaked Compliance Access Key or Admin API key calls for three actions: immediate deletion, an audit of its use, and rotation of the downstream credentials within its reach. The audit runs against the Claude Compliance API's Activity Feed and narrows results in two stages. Matching the specific key is client-side work: retain entries where `actor.api_key_id` equals the compromised key's ID and `actor.type` equals `api_actor`. The query itself is limited by activity type, by passing `activity_types[]=compliance_api_accessed`.